Tomasz, a freelance developer, is scripting Zoom account chores: changing an email address, setting a new password, switching a presence status. Read-only access got him nowhere, and he needs to know which permission lists these changes.

The Zoom plugin for Claude, in the anthropics/knowledge-work-plugins repository, includes a reference of Zoom's classic OAuth scopes, the named permissions an app asks for. There `user:write` is described as "View and manage your user information". Its user-management APIs include Create users, Update a user, Delete a user, Update user status, Update user settings, Update a user's email, Update a user's password, Update a user's presence status, Bulk update features for users and Revoke a user's SSO token. Each of his three chores has a matching entry, so `user:write` is the scope he adds to his app's request.